There is no need to reinstall a connector, skill, or plugin when the Customize entry in Claude turns into Plugins. Everything already on your account carries over and stays usable through the switch to the unified Plugins page, so the typical user or organization can take no action. Admins should check one case, though: a Team or Enterprise organization whose Skills setting is off loses plugins in Claude Desktop from November 30, 2026 unless Skills is enabled first.